At an accounting firm, Gareth maintains internal scripts on a Windows PC. A colleague on a Mac sent him a one-line installer for Anthropic's terminal coding assistant, but that line was labeled for macOS and Linux. He wants to know what the Windows equivalent is.

Claude Code, Anthropic's agentic coding tool, has its own recommended install command for Windows, which is run in PowerShell:

```powershell
irm https://claude.ai/install.ps1 | iex
```

It retrieves the PowerShell script at `https://claude.ai/install.ps1` and passes it to `iex` to be executed. The anthropics/claude-code README marks this as "Windows (Recommended)". His colleague's command points to a different script, `install.sh`, which is the recommended route for macOS and Linux. Windows users also have a WinGet option, `winget install Anthropic.ClaudeCode`, though the PowerShell command is the one that carries the recommended label. After installing, Gareth goes to his project directory and runs `claude`.